**New to this. Each Claude Tag workspace in the API response seems to have two IDs. Which one is Slack's?**

The nested one. In a workspace object from the Claude API's beta List Slack Workspaces endpoint, `slack.workspace_id` is Slack's own identifier for the workspace. It starts with `T`, such as `T0123ABCD`. The top-level `id` is a different value, the workspace object's identifier, and it starts with `slws_`. The prefix tells you which of the two you are holding.

The difference matters when you filter the list: the `slack_workspace_id` query parameter expects the `T` value, not the `slws_` one. Slack's identifier appears in the object like this:

```json
{
  "slack": {
    "workspace_id": "T0123ABCD"
  }
}
```